A release engineer is auditing the anthropics/sandbox-runtime repository before her team builds on it, and she finds a folder of request files that look as if they were written by someone else. She needs to record where they came from and under what licence.

The folder is `test/fixtures/aws-sigv4-suite` in the repository of the Anthropic Sandbox Runtime (srt). Its contents are a subset of `aws-sig-v4-test-suite`, the official test suite for AWS Signature Version 4 (SigV4). The files were vendored, meaning copied into the repository, from the copy that boto/botocore ships at `tests/unit/auth/aws4_testsuite`. They are under the Apache License 2.0, and the fixtures' README points to NOTICE for that. Her inventory entry should therefore name botocore as the origin, Apache 2.0 as the licence, and state that only part of the official suite is included.